Artifacts must be turned on for the organization before a standalone Claude Design project can move to Claude on Team and Enterprise plans, since a moved project becomes an artifact. Enterprise plans that use custom roles add one more requirement: the role of the person moving the project needs artifacts as well.